# Questions and answers: missing prompt cache information in Claude Code

Claude Code's prompt cache reuses context that the API has already processed. Several of its indicators and switches depend on the Claude Code version or on a setting.

**Why does `/usage` show no `Prompt cache (main)` line?**
The line requires Claude Code v2.1.251 or later, and it joins the Session block only after the main conversation's first response. When present, it gives the session's hit ratio, its miss count, and whether the cache is currently warm.

**Can a status line show the same figures?**
Yes. A status line script can read them from the `prompt_cache` object, which also needs v2.1.251 or later.

**Why is a miss counted without an explanation?**
Text such as `likely cause: tool definitions changed` describes the last miss and needs v2.1.260 or later. Even then, Claude Code adds it only when it can identify a cause.

**Where did the cache countdown go in the VS Code extension?**
With the New Look setting on, the prompt cache clock icon is hidden during the countdown, and hovering over the model name in the prompt box reveals the minutes left. After a change of model, effort level, thinking, or fast mode, those minutes are not shown until the next response, though the countdown keeps going. With New Look off, the icon itself shows the time, such as **12m**.

**Why is the main conversation still cached with `DISABLE_PROMPT_CACHING_HAIKU=1`?**
Check two things. The variable targets the default Haiku model, the one the `haiku` alias resolves to, and turns caching off wherever that model runs. It extends to the main conversation, when that model is your main model, only on v2.1.283 or later.